An HTTP 401 response reading "Invalid signature" is what the Zoom plugin's example webhook server returns when a request's signature fails to match:

```javascript
if (!verifyWebhookSignature(req)) {
  console.error('❌ Invalid webhook signature');
  return res.status(401).send('Invalid signature');
}
```

The expected value is `v0=` followed by a hex HMAC-SHA256 hash, keyed with `ZOOM_WEBHOOK_SECRET`, of the string `v0:${timestamp}:${JSON.stringify(req.body)}`. The timestamp is taken from the `x-zm-request-timestamp` header, and the result is compared with the `x-zm-signature` header. All of this happens in `verifyWebhookSignature`, a function in the partner-built Zoom plugin's guide "Retrieve Meeting Details and Subscribe to Events".